A warehouse manager named Luis got halfway through judging the rules of his company's inventory software on Monday, then had to leave for a delivery problem. On Wednesday he wants to continue without answering the same questions twice.

The `modernize-review` command of the code-modernization plugin for Claude Code handles this when it chooses rules. It reads `BUSINESS_RULES.md`, where each rule is a card with a `### RULE-NNN` heading, a Priority and a Confidence. Some cards also carry a suspected defect or an SME question, which is a question for a subject-matter expert. The command then reads `analysis/$system/RULE_REVIEWS.json` if that file exists (`$system` being the system's name). Rules already decided there are skipped, and the command tells Claude to say how many. Luis is asked only about rules that remain undecided.